**What Claude Code tells you when a gateway spend cap is hit**

If you use Claude Code through a gateway and reach its spend limit, the limit-reached message can state which cap you hit, when it resets, and what the operator wrote. That detail appears only when the gateway runs 2.1.225. It came on August 8, 2026, when Claude Code 2.1.225 extended its usage warning with gateway spend-limit support.